**Q: When someone spins up a fresh incident channel in Slack, what does Claude do first under claude-tag-oncall? Do we have to trigger anything?**

Nothing needs triggering. The `incident-init` skill runs automatically, once per channel, on Claude's first turn in a new incident or alerts channel. It does not run in a channel already set up as a team's monitoring channel. It loads the oncall memory (the shared notes saved during team setup), picks the owning team, and posts one short "what's broken / what I can reach" message.

If something was asked, it hands off to `incident-investigate`. When the channel was plainly opened for a live outage, that handoff happens immediately without anyone asking. In any other case it waits to be asked.